**Q: Can Claude delete a client through the Nevis connector? I don't think I saw a tool for it.**

You read the list correctly. The tool list for the Nevis MCP connector, which lets you work with the Nevis wealth management platform from Claude, includes no tool for deleting a client. It has five client tools:

- nevis_create_client
- nevis_get_client
- nevis_update_client
- nevis_list_clients
- nevis_list_client_summaries

Going by their names, these cover creating, retrieving, updating and listing clients, along with listing client summaries. Delete tools do appear in the list for other kinds of records: nevis_delete_task, nevis_delete_note and nevis_delete_comment. Clients have no counterpart to those three.